Managed Agents and the Messages API handle Model Context Protocol (MCP) servers differently. In Managed Agents, servers are declared on the agent, and every session provides credentials by pointing to a vault, which keeps secrets out of the agent definition. With the Messages API, where the beta MCP connector is used, each request carries an `mcp_servers` array plus a matching `mcp_toolset` entry inside `tools`.